**Kostiantyn Vlasenko on what he would have done differently**

Kostiantyn Vlasenko, the creator of the stress management app Respiro, was asked in the Claude Code Day Zero Questionnaire of May 1, 2026 what he would change if he could go back in time. He answered: "I wish I had realized earlier that building a product is actually the easy part. Communicating its value is much harder!" He added that building something high-quality is surprisingly easy today, especially with tools like Claude, and he placed the real challenge in getting people to understand why a product matters and why they should care. The questionnaire is part of Anthropic's "Day zero: founder stories" series.